**Keeping remote working copies out of the project folder**

Owen connects to his team's build server over SSH from Claude Desktop. The extra working copies his sessions create pile up inside the project, under `<project-root>/.claude/worktrees/`, and he would rather they lived elsewhere on that server.

The `worktree.location` setting chooses the folder on a remote machine where Desktop SSH sessions create their git worktrees. It requires Claude Desktop v1.44121.0 or later and goes in `~/.claude/settings.json` on the remote machine. When it is unset, worktrees go inside the project.

```json
{
  "worktree": {
    "location": "~/worktrees"
  }
}
```

Its reach is narrow: the desktop app is the only reader. Claude Code's `--worktree` flag, the `EnterWorktree` tool, isolated subagents, and background sessions all ignore it. A **Worktree folder** set on the SSH connection in Desktop takes precedence, and if Owen's organization restricts which folders sessions may use, Desktop keeps worktrees inside the project.